**A macOS-only callback in the Windows Zoom Video SDK template**

One share method in the Zoom plugin's Windows template for `IZoomVideoSDKDelegate` applies only to macOS. It reports changes to the list of unsharing windows:

```cpp
void onUnsharingWindowsChanged(IVideoSDKVector<void*>* windowsList,
                               IZoomVideoSDKShareHelper* pShareHelper,
                               IZoomVideoSDKUser* pUser,
                               IZoomVideoSDKShareAction* pShareAction) override {
    // Called when list of unsharing windows changes (macOS only)
}
```

Two other Zoom Video SDK callbacks sit in the same group without that mark. A change in which monitors are actively displaying a share goes to `onSharingActiveMonitorChanged`, and an altered share setting goes to `onShareSettingChanged`.